**Is there something more thorough than a bigger polling overlap?**

*I poll Compliance API local sessions with overlapping `updated_at.gte` windows. I could keep widening the overlap, but is there a better safety net?*

Yes: add a periodic reconciliation pass over an older time window. It works because the endpoints for local sessions (those on users' machines, in Claude Enterprise organizations) differ in precision. The list endpoint's `updated_at` is only a lower bound and can momentarily lag. These two requests, by contrast, always reflect the exact latest retained Claude API call:

```
GET /v1/compliance/apps/sessions/local/{session_id}
GET /v1/compliance/apps/sessions/local/{session_id}/messages
```

Revisiting sessions from an earlier window and retrieving each one, or its messages, gives you that exact state. It is the more thorough alternative to stretching the overlap. Deduplicate re-fetched messages on `id` as you merge them.